**An agent that thinks across tool calls**

An agent that thinks across tool calls is an application on the Claude API that combines tools with thinking, Claude's feature for reasoning before it answers. Such an agent can reason between one tool call and the next, and it can keep its reasoning from turn to turn. A small inventory agent is one example. The application sends thinking blocks back in the tool loop, returning each assistant turn exactly as it came. Which earlier thinking blocks are kept depends on the Claude model in use.